# How to Start an In-Meeting Zoom App

These steps follow the quick start in the In-Meeting Apps guide of the Zoom plugin, kept in Anthropic's knowledge-work-plugins repository. The code belongs to the frontend, the half of the app that runs in Zoom's embedded browser.

1. Import `zoomSdk` from the `@zoom/appssdk` package.
2. Call `zoomSdk.config()` first, passing the capabilities `shareApp`, `getMeetingContext` and `getUserContext`, with `version` set to `'0.16'`.
3. Call `zoomSdk.getMeetingContext()` and read the meeting ID from the `meetingID` field of the result.
4. Call `zoomSdk.shareApp()`.

```javascript
import zoomSdk from '@zoom/appssdk';

await zoomSdk.config({
  capabilities: ['shareApp', 'getMeetingContext', 'getUserContext'],
  version: '0.16'
});

const context = await zoomSdk.getMeetingContext();
console.log('Meeting ID:', context.meetingID);

await zoomSdk.shareApp();
```

The two methods used after configuration, `getMeetingContext` and `shareApp`, are the same pair that the guide names as key APIs for a sidebar app, which is a panel shown alongside the meeting.

Server work goes in the other half of the guide's architecture, an Express/Node.js backend that the frontend reaches with `fetch`. That backend exchanges OAuth tokens, stores tokens (in Redis), makes REST API calls and holds the business logic.

The guide names the skills to use along the way. `zoom-apps-sdk` is the primary one, `oauth` handles authentication, and `zoom-rest-api` is an optional addition for server-side API calls.